**New to this. I hit ← in Claude Code, my chat vanished and I'm looking at a list of sessions. How do I get back, and how do I quit?**

You backgrounded your conversation and opened agent view, the research-preview screen for background sessions. Since Claude Code v2.1.218, doing this from a foreground session shows `Your conversation moved to the background` above the list.

To go back, press `Esc` at the root of agent view. That release made it return to the conversation you backgrounded instead of exiting to the shell. To quit, press `Ctrl+C` twice, which remained the exit. If the conversation can't be reopened, Claude Code exits and prints a `claude --resume` command for it.